**Q: One of our workspaces runs Claude Opus 5.6. In Python, can a single call give it 2,000 requests per minute and drop its custom input token cap?**

Yes. Claude Opus 5.6 is covered by the Claude Opus 5.5 rate limit group, so you update that group through the Rate Limits API:

```python
import anthropic

client = anthropic.Anthropic()

entry = client.organization.workspaces.rate_limits.update(
    "rlt_01NwFawrTvAijwqn8AjKVBPS",
    workspace_id="wrkspc_01JwQvzr7rXLA5AGx3HKfFUJ",
    limits=[
        {"type": "requests_per_minute", "value": 2000},
        {"type": "input_tokens_per_minute", "value": None},
    ],
)
```

The rate limit ID is the positional argument, and `workspace_id` is a keyword. The integer sets an override, while `None` clears one so the organization's value is inherited again. Both models share the group's limits. Look up your own rate limit ID, because IDs differ among organizations, and use Admin API credentials.